**`resolved_by` and `resolution_id` after a denial**

`resolved_by` and `resolution_id` are fields of a Connector Request, the object that gathers members' requests for one directory connector. A denial made with the Claude API's Deny Connector Request endpoint (`POST /v1/organizations/connector_requests/{directory_connector_id}/deny`) uses the calling Admin API key as `resolved_by` and one new `resolution_id`. The endpoint is part of the beta Connectors API, which requires `anthropic-beta: ce-connectors-2026-09-16`. It is available to Claude Enterprise organizations only, not to Claude Platform (Claude Console) organizations or organizations with HIPAA readiness enabled.